Instagram Insights – Automations.app is a plugin listed in the Claude marketplace on claude.com. According to its listing, it analyzes Instagram Insights, the analytics data that Instagram provides, for professional accounts. The analysis covers three content formats, which are Reels, Stories and carousels, and four measures of performance, which are reach, engagement, retention and follower growth.